**Worked example: a developer moves her context to Claude**

Priya, a developer on the Pro plan with Claude's new memory experience, has used another AI service for a year and wants Claude to know her projects and habits.

In Claude Desktop she opens Settings > Your Claude and selects "Import" (with the older Settings layout she would have started in Settings > Memory). The import flow displays a recommended export prompt and a text box for the results.

She reads the prompt before using it. It tells the other service to list every stored memory and all context learned from past conversations, in one code block, with each entry in this form:

```
[date saved, if available] - memory content
```

The categories that it names are instructions about how to respond; personal details; projects, goals, and recurring topics; tools, languages, and frameworks; preferences and corrections; and any other stored context. Her words are to be kept verbatim where possible, no entry may be summarized, grouped, or omitted, and the service must confirm afterward whether the set is complete.

The prompt can be customized to exclude sensitive information before importing, so Priya is free to edit it. Her current service can generate files, so she also requests the export as a Markdown file for her records.

After she pastes the output and submits it, her frameworks and project goals appear, but a note about her weekend hiking does not. Claude's memory is built to focus on work-related topics, and personal details unrelated to work may be dropped; imports are also still experimental. Priya selects "Open" next to Claude's memory in Settings > Your Claude and enters the note in the "Tell Claude what to change" box. Asking Claude in chat was her alternative.